**Q: I've got a slow tool on my MCP server and want to send progress updates while it runs. What am I allowed to put on the response stream?**

With the Model Context Protocol (MCP) Streamable HTTP transport, revision 2026-07-28, answer the request with a Server-Sent Events (SSE) stream, using `Content-Type: text/event-stream`. Before the final response, the server MAY send JSON-RPC notifications on it, such as `notifications/progress` or `notifications/message`.

There is one firm limit on those notifications: they MUST relate to the client request that originated the stream. Progress for a different `tools/call` doesn't belong there. When the tool finishes, send the final JSON-RPC response, which SHOULD terminate the stream.